"Unity Common Issues" is a troubleshooting guide in the Video SDK skill of the Zoom plugin, a Claude plugin for planning, building and debugging Zoom integrations. The plugin is kept under `partner-built/zoom-plugin` in Anthropic's `knowledge-work-plugins` GitHub repository. The guide is divided into four problem areas: APIs that are missing in Unity compared with the native docs, join/session event issues, platform build permission problems, and rendering/state mismatch. Each area comes with two short checks or fixes for the developer to work through.